**After Claude maps my course order, do I have to retype the syllabus myself?**

*We went back and forth on the dependency graph and I finally like the sequence. I was about to open a blank file and copy it all over by hand.*

Claude can write it for you. Once the order in the graph is settled, ask for the revised syllabus and Claude produces a week-by-week schedule with chapter mappings, based on the sequence you landed on and ready to hand to students. For example:

```
Write the revised schedule based on the reorder we landed on. Week by week, with chapter mappings.
```

You can also ask Claude to deliver that revised syllabus as a document.